**I've been afraid to run `claude rm` because I assume it wipes the whole conversation. Does it?**

It doesn't. In Claude Code, `claude rm <id>` removes a background session from the list, but the conversation transcript stays on your local machine, and you can still get to it through `claude --resume`. What the command may delete is a worktree that Claude created for the session, and it does so when that is safe. Claude Code can also refuse to delete the session because of its worktree, for example when it has unpushed commits. The `<id>` is the short ID printed by `claude --bg`. Background sessions are part of agent view, which is in research preview.